**Still blocked after the administrator changed the setting**

A person signed in to Claude Desktop with a blocked account stays blocked after an administrator loosens the rules, because that device doesn't receive the update. With an account in the organization, logging out and signing in to it fixes this. Without one, the person signs out, quits the app, and removes `saved-org-lock.json` from the application data directory; a later sign-in to the organization restores the block while it's switched on. The Enterprise Admin Console settings involved are **Allowed organizations** and **Block other accounts after a member signs in**.